Correct syntax is not enough for Claude Managed Agents to accept web tool settings when an agent or a session's tools are created or updated. A plain, valid hostname is refused if Anthropic's crawler may not access that domain. A two-letter uppercase code is refused if the search provider lacks that country, and the error text then ends `not a country the search provider supports`. A time zone string is refused if it is not a valid IANA zone. The fields to inspect are `allowed_domains`, `blocked_domains`, `user_location.country` and `user_location.timezone`.